**Why billed reviews can continue after Claude Code Review is turned off**

An admin turns off **Code review** on a repository's row, or turns off the switch under **Review** on claude.ai's Claude Ship page, and billed reviews still start on pull requests. Such reviews remain subject to the spend limit for Code Review. Neither switch prevents them, because they can be started by a Claude Approvals policy. Ending them takes either a change to that policy or turning Approvals off.